**Q: Is there a sample Claude Code Action prompt for security checks on a PR?**

The Claude Code Action documentation uses one as its example of a custom prompt template, meaning a `prompt` input filled in with GitHub context variables. It inserts the PR number and repository name, then asks Claude to analyze that PR for security vulnerabilities. The four focus areas are SQL injection risks, XSS vulnerabilities, authentication bypasses, and exposed secrets or credentials, and any issues found are to get a severity rating of Critical/High/Medium/Low.

```yaml
- uses: anthropics/claude-code-action@v1
  with:
    prompt: |
      Analyze PR #${{ github.event.pull_request.number }} in ${{ github.repository }} for security vulnerabilities.

      Focus on:
      - SQL injection risks
      - XSS vulnerabilities
      - Authentication bypasses
      - Exposed secrets or credentials

      Provide severity ratings (Critical/High/Medium/Low) for any issues found.
    anthropic_api_key: ${{ secrets.ANTHROPIC_API_KEY }}
```